During code review on a trivia-question generator, a teammate notices that the app is switching from pasted excerpts to whole almanac files and asks, out of curiosity, how that feature is classified for zero data retention (ZDR). The developer wants a one-line answer for the pull request. PDF support on Claude Platform, the stable feature that lets Claude read files sent in `document` content blocks, is ZDR eligible. The classification comes with a qualifier that belongs in the same line: restrictions apply to Covered Models, a designated category of models. An accurate note therefore reads "PDF processing: eligible for ZDR, with restrictions for Covered Models." Writing only "eligible" would drop the exception, so the developer keeps both halves and checks whether the app's chosen model is a Covered Model.